**Settings files for Claude Code sandbox settings**

`~/.claude/settings.json` and `.claude/settings.local.json` are the files where you add settings for Bash sandboxing, the Claude Code feature that limits where Claude's shell commands write files and which hosts they reach. The file you pick sets the scope. An entry in `~/.claude/settings.json` applies across your projects, and an entry in `.claude/settings.local.json` applies to one project. Claude Code can ignore entries in the single-project file, for instance under certain managed settings.